**Three subagents, one UI. Will a single thread stream preview all of their output?**

It won't. A connection previews only the thread it is reading, so three subagent threads call for three connections.

The feature came to Claude Managed Agents on July 22, 2026, when session thread event streams gained event deltas, which are previews of text delivered while the model is still generating it. You opt in with the `event_deltas[]` query parameter, the same one that the session-level stream accepts, on this endpoint:

```
GET /v1/sessions/{session_id}/threads/{thread_id}/stream
```

Open that stream once per `thread_id` you want to display, add `event_deltas[]` to each request, and route every connection's preview text to the matching panel in your UI.